# Self-test: where does each exception go?

These exercises cover the beta browser toolset in Anthropic's Python and TypeScript SDKs. A driver is your class that operates the browser, and its members are the actions Claude calls. For each case, decide what Claude reads and whether the run survives.

**1. A member raises `ToolError` with the text "No element matched."**
Claude gets that message as an error result. The run continues.

**2. A Python member hits an uncaught `TimeoutError`.**
The SDK turns it into an error result shaped `ClassName: message`, so it begins with `TimeoutError:`. In TypeScript, the shape is `Error: message`. The run continues here as well.

**3. The uncaught exception's message contains `/home/dev/profile`.**
The path reaches Claude. The SDK hides no local paths in a member's error text. It also leaves them in the line returned by an action like `left_click`, in a failed download's error and in a dismissed dialog's message. The remedy for errors is to catch them inside the member and raise (TypeScript: throw) a `ToolError` carrying your own sentence.

**4. The file policy refuses a call with a `ToolError`.**
Its text is delivered exactly as written, which also holds for the URL policy and the `confirm` callable. Write those messages without local paths.

**5. A call arrives after `close`.**
The SDK raises `ToolsetUsageError`. Claude is shown nothing, and the run stops. Configuration errors and misuse of the SDK during a call end the same way.

**6. The state report method, `_browser_state` (TypeScript: `browserState`), raises `ToolError`.**
This is the trap. Any exception from that method produces `ToolsetUsageError`, so the run stops.

**7. Who catches `ToolsetUsageError`?**
Your own code has to. The tool runner lets it through, and so does `tool_result` (TypeScript: `toolResult`).